**Worked example: a demand picture in `supplier-quote-request`**

In Anthropic's Claude for Manufacturing plugin, the `supplier-quote-request` skill prepares a request for suppliers to quote a part. Step 3 builds the demand picture, which tells suppliers how much the plant needs. It consists of three labelled figures, each with its window and as-of date, or an explicit statement that the figure is absent. These are the skill's own examples:

| Figure | When present | When absent |
|---|---|---|
| Historical usage | 1,200 lb over 2026-07-20 to 2026-08-28, as of the 2026-08-31 export | no purchase or receipt for this material in the window searched, 2026-06-01 to 2026-08-31 |
| Open demand | 2 open work orders, 440 pieces, due 2026-09-14, as of the 2026-08-31 export | no open work orders or sales orders for this part in the export |
| Forecast | EAU 5,000, labelled forecast, from the customer's RFQ | no forecast supplied |

All three rows must appear. Suppliers price 100 a year very differently from 10,000 a year, and they cannot price against a missing row, so a package stating only the absence of usage has no demand picture.

A usage figure such as the 1,200 lb is totalled in code. Units consumed, number of purchase orders, number of receipts and the window they span are each computed over the rows, then listed with filter and as-of date in the figures block that `shared/computed-figures.md` covers.

The forecast is never inflated to win a better price. If no usage history exists, the request says so rather than leaving the volume out.

Step 3 also states the buyer's delivery requirements: the required first article date and the production schedule the part must land against. These come from open demand and planning data where available. Otherwise Claude asks directly and says the dates were supplied rather than sourced.